**Why the cache missed: the `last_miss_cause` object in Claude Code's status line data**

Claude Code's status line is a bar at the bottom of the interface that runs a script you configure, passes it JSON session data on stdin, and displays whatever the script prints. One part of that JSON, the `prompt_cache` object, summarizes how the session's main conversation uses the prompt cache. Subagent requests aren't counted in it. A cache miss, in these statistics, is a request that re-processed content the cache already held.

Within `prompt_cache`, the `last_miss_cause` object gives Claude Code's diagnosis of the most recent miss. It reports the cause that Claude Code identified as likely, and it requires Claude Code v2.1.260 or later.

The diagnosis sits in an array named `causes`, which holds one or more cause names. Examples include `tools_changed`, `system_prompt_changed`, `ttl_expired_5m` and `likely_server_side`. Since a single miss can carry several names, a script should handle the value as a list.

Two of the causes bring extra numbers onto the object:

| Cause | Added fields | Meaning |
| - | - | - |
| `tools_changed` | `tools_added`, `tools_removed` | How many tools were added to or removed from the request |
| `system_prompt_changed` | `system_char_delta` | The change in the system prompt's length, in characters |

A `null` value has two possible meanings. `last_miss_cause` is `null` from the start of a session until the first miss occurs, and it is `null` again whenever Claude Code couldn't identify a cause for the latest miss. A `null` is therefore no proof that the session has had no misses. The neighboring field `prompt_cache.last_miss_at`, which is `null` only while the session has no misses, tells the two cases apart.